Imagine two Claude API calls that each take four minutes from start to finish, made by a client with a one-minute limit per attempt. The streamed call is unaffected by that limit as long as its response headers arrive within the first minute. The non-streaming call exceeds it: headers come only with the completed response, so Claude's entire response time and the reading of the body are all measured. File downloads behave like the streamed call, with only the wait for headers counted. In the Anthropic TypeScript SDK, the option behind this limit is `timeout`, given in milliseconds.